The `/feature-dev` command in the Feature Development Plugin (GitHub repository anthropics/claude-plugins-official) runs a workflow of seven phases in a fixed order:

1. Discovery
2. Codebase Exploration
3. Clarifying Questions
4. Architecture Design
5. Implementation
6. Quality Review
7. Summary

Its prompt states the overall approach up front: understand the codebase deeply, identify and ask about all underspecified details, design elegant architectures, and only then implement.